**Q: If I give a Claude Code session a name that another open session on my laptop already has, I just end up with two sessions sharing that name, right?**

No. Claude Code 2.1.232 made interactive sessions on one machine keep unique names. When you start or rename a session using a name that another live session already holds, Claude Code gives it a variant in the form `name-word-word` and tells you so.

That release also added two rows to `/config`. One is "Dialog expiry". The other, "Messages from your other sessions", controls inbound cross-session messages, with the choices accept, hold or refuse.